**Managing manual QA work through an agent**

Recording per-case results in a manual run, writing or revising manual test cases and suites, and starting and following exploratory testing sessions are all tasks a team can request from an AI coding agent in natural language. Releases or milestones can be listed, inspected, created and updated the same way. The TestDino Plugins README names manual testing, releases and exploratory sessions among the capabilities of the TestDino MCP server.